**Role cards for a three-agent research session (Claude Managed Agents, beta, Python)**

When an agent must read untrusted webpages and also change files, one recommended design divides the work among three agents in a multiagent session.

**Lead.** This is the agent that the session runs. It holds no built-in tools. It reads your message and the other agents' replies, and it gives a task to each. It names the fetcher and the writer in the `predefined_agents` list of its `subagents` (`predefinedAgents` in Java and PHP; `PredefinedAgents` and `Subagents` in C# and Go).

**Fetcher.** It reads webpages and search results and returns short results in a format that its system prompt requests. Its only tools are the two web tools, each with `allowed_domains`:

```python
fetcher_tools = [{
    "type": "agent_toolset_20260401",
    "default_config": {"enabled": False},
    "configs": [
        {"name": "web_fetch", "enabled": True,
         "allowed_domains": ["docs.example.com"]},
        {"name": "web_search", "enabled": True,
         "allowed_domains": ["docs.example.com"]},
    ],
}]
```

Data can still leave this way: the fetcher can send some of what it reads to the sites on its `web_fetch` list and to the search provider in its queries.

**Writer.** It reads the lead's task and returns its result. It holds the tools that write files, run commands or change records, and no web tools. Its tools stay on the `auto` or `always_ask` permission policy, because the lead can relay text that came from untrusted pages.

**Shared by all three.** The sandbox, its files and the vault credentials are common to the session, so only tools and conversations are separated. Stronger isolation takes two sessions with separate environments and vaults, with your application passing only fixed fields, such as an order ID, between them.